A board-game publisher's rules assistant returns answers that its app splits into a ruling and a page reference. The team plans to compare Fable and Mythos models and needs to know which ones can keep that two-field shape without parsing tricks.

Structured outputs on Claude Platform make Claude's response follow a schema that the developer supplies. Seven models in these two families support the feature. The Fable models are `claude-fable-5-2`, `claude-fable-5-1` and `claude-fable-5`. The Mythos models are `claude-mythos-5-2`, `claude-mythos-5-1`, `claude-mythos-5` and `claude-mythos-preview`.

For the comparison, the developer sets `model` to one of those IDs, sends a schema with the ruling and reference fields in `output_config.format` with `type: "json_schema"`, and reads the JSON from the response's text content block. The app should allow for the rare response that does not match the schema.